A team that handles incidents in Slack may want Claude to keep an eye on its monitoring tools and report findings, or to sit in incident channels and help investigate. It may also want to leave its existing on-call rotation as it is. The feature that fits is Claude Tag on-call, available to organizations on the Team and Enterprise plans. With it, the rotation stays with the team, and Claude works next to the person currently on call.